`request_counts` is a field on the batch object in Claude's Message Batches API. It holds counts of requests by state, including `processing`, `succeeded` and `errored`. While polling, `processing` shows how much work is still underway, and once the batch has ended the other two summarize the outcome. In the TypeScript SDK, with `messageBatch` as the created batch:

```typescript
const batch = await client.messages.batches.retrieve(messageBatch.id);
console.log(`Processing: ${batch.request_counts.processing}`);
console.log(`Succeeded: ${batch.request_counts.succeeded}`);
console.log(`Errored: ${batch.request_counts.errored}`);
```